**Fetching a file's content from the command line (Claude API)**

Fetching a tool-generated file from a shell takes a file ID and an API key. The ID goes into the URL path under `https://api.anthropic.com/v1/files/`, followed by `/content`, and the key follows the word `Bearer` in an `Authorization` header:

```bash
curl https://api.anthropic.com/v1/files/$FILE_ID/content \
    -H 'anthropic-version: 2026-10-21' \
    -H "Authorization: Bearer $ANTHROPIC_API_KEY"
```

This curl request calls the Claude API method named Download File.